*Does Section only use Claude inside its own office, for drafting and such?*

No, Claude also shapes what Section offers its customers. Anthropic's case study on Section, an AI workforce transformation company, names three outward-facing uses. Section relies on Claude to inform and develop its AI upskilling programs, which train workers to use AI. It also uses Claude when advising clients on AI transformation. The third use is ProfAI, Section's AI coach, which Claude powers. Section's approach begins with an AI-powered workforce internally and extends to building AI into all of its products and services.